`tool_choice` can force a call to the advisor tool, a beta Claude API feature (header `advisor-tool-2026-03-01`) in which an executor model consults a higher-intelligence advisor model mid-generation. On a Messages API request, give it this value:

```json
{"type": "tool", "name": "advisor"}
```

The field is spelled `toolChoice` in the Java and PHP SDKs and `ToolChoice` in the C# and Go SDKs. Two conditions produce a `400 invalid_request_error`: an executor model that rejects forced tool use, and a request that turns on manual extended thinking with `thinking: {type: "enabled"}` instead of using adaptive thinking.